**Starting Claude Code through a corporate launcher**

An organization that names a launcher under `processWrapper` in Claude Code's managed settings can have Claude Desktop on 3P (third-party deployments) start Claude Code through it. The app looks in the device's managed settings, or in the host's managed-settings files when connecting over SSH to Linux or macOS. Server-managed settings are not consulted for it. Tasks, title generation, connection tests, WSL sessions and sessions on a Windows device all bypass the launcher. The switch for this behavior, added in 2.7032.0, is the boolean `claudeCodeProcessWrapperEnabled`.